On the Data retention page of the Claude Console, choosing a workspace in the top dropdown menu reveals a value under **Encryption key** that you need when writing the sample key policy for a customer-managed encryption key (CMEK) on Claude Platform on AWS. The value is labeled **Compartment ID**. To read it through the API, call the Get Workspace endpoint and take `compartment_id` from the response.